**Q: Someone shared a status page made with the Project Artifact plugin, and it has little labels on it. What are those?**

Those are status pills, and the Project Artifact plugin uses them to give an at-a-glance view of a project's progress. There are four labels:

- done
- now
- next
- warn

The pills are one feature of the tabbed status page that the plugin generates and publishes as a claude.ai artifact. That page also carries an overview with success criteria, a workstream sequence view, and a persistent "next steps" strip.